# Worked example: reading a flagged message on Google Cloud (Anthropic managed)

A reviewer has a message ID from a review case and wants to see the flagged exchange. Her organization reaches Claude through Google Cloud (Anthropic managed), so she calls Get Review Item, the beta Compliance API endpoint for one flagged message, through Google's host. With `ANTHROPIC_GOOGLE_CLOUD_PROJECT` and `ITEM_ID` set, she runs:

```bash
curl https://claude.googleapis.com/v1/projects/$ANTHROPIC_GOOGLE_CLOUD_PROJECT/locations/global/claudeOrganization/invoke/v1/compliance/review/items/$ITEM_ID \
    -H 'anthropic-version: 2026-10-21' \
    -H "Authorization: Bearer $(gcloud auth application-default print-access-token)"
```

The URL has two halves. Everything through `/locations/global/claudeOrganization/invoke` is the Google Cloud prefix for her project, and `/v1/compliance/review/items/$ITEM_ID` is the endpoint's own path. The shell runs `gcloud auth application-default print-access-token` and places the resulting Google application-default access token after `Bearer`.

She then reads three parts of the response, which have this shape in the endpoint's sample output (values are placeholders):

```json
"actor": {
  "email_address": "email_address",
  "type": "user_actor",
  "user_id": "user_id"
},
"read_reason": { "type": "safeguards_review" }
```

`read_reason` explains why the item is readable, and `safeguards_review` means Anthropic flagged it for the organization to review. The `actor` of type `user_actor` attributes the message to a user; `email_address` is set only for a current member of an organization that the API key can read.

Last, she opens `details.content.response`. It is a Message object with `"type": "message"` and `"role": "assistant"`, and the sample includes `id`, `container`, `content`, `context_management`, `model`, `stop_reason`, `stop_sequence`, `usage`, `incomplete_content` and `input_transformations`. Thinking blocks and unpublished fields are removed from it.